**Q: I'm new to Claude in Chrome. It was moving along fine, then a box saying "New permissions required" popped up when I went to a different website. What is that?**

You've reached one of the websites on which Claude in Chrome requires approval for every action. When you navigate to such a site, the **New permissions required** prompt appears, and Claude asks for your permission before it accesses the page or takes any action there.

The prompt shows up wherever you're using Claude in Chrome: the extension side panel, Claude Cowork, or Claude Code. You can respond with "Allow this action" for a single step, "Always allow actions on this site" for ongoing access to a site you completely trust, or "Decline" to stop that action.